A company-wide update should sound as if it came from inside the company, so Claude is asked to use "we" and to phrase many items along the lines of "we did this" or "we did that". Brevity matters as well, with each bullet probably kept to about one or two sentences. Both style rules appear in company-newsletter.md, the newsletter guide of the internal-comms skill in the anthropics/skills GitHub repository from Anthropic.